**Q: Quick budget check for Claude prompt caching: reads are always 10% of the input price, right? And what do writes cost?**

Don't hard-code that 10 percent. A cache read, meaning a request that reuses an already cached prompt prefix, generally costs 10 percent of the base input token price, but there are per-model exceptions. The read price differs by model, so no single figure covers every Claude model, and you should look up the rate for the one you call. Reads do cost much less than uncached input.

Writes go the other way. Storing new content in the cache with the 5-minute TTL (time to live, the entry's lifetime) costs 25 percent more than base input tokens. Any content that isn't cached is billed as regular input.